"Build and refine the agentic workflow" is Step 5 of the six-step code modernization process that Anthropic's forward deployed engineers describe in "How to prepare for AI-driven code modernization projects" (September 23, 2026). In this step a team uses Claude Code to develop a customized dynamic workflow for modernizing its codebase, one that distributes the work across many smaller parallel subagent workstreams. The authors recommend the code modernization plugin as the starting point.